**Timeline: Austin Lau's path to Claude Cowork**

Austin Lau is growth marketing lead at Anthropic. This sequence follows his own account of how he and other users moved between Claude's workspaces.

**2024.** Claude was in a chat window. A person asked a question and got an answer, and turning that answer into something useful was left to them.

**2025.** Claude Code, in Lau's words, "let engineers ship at a pace that made the rest of us a little jealous." He began using it himself for long, multi-step tasks that chat wasn't equipped to handle. His work was non-technical, and he chose Claude Code because Claude Cowork did not exist yet. He says that within a week he went from not knowing what a terminal was to building Claude Code workflows that finished 30-minute tasks in 30 seconds.

**June 3, 2026.** Lau's article "Best practices for getting started with Claude Cowork" carries this date. It covers when to use Claude Cowork, how to decide what workflows to delegate, and concrete steps for a beginner. He wrote in it that 90% of his work was happening in Claude Cowork, the workspace for delegated work in the Claude desktop app.

Lau's article also explains how these products relate. Claude Cowork and Claude Code share the same engine under the hood. More broadly, the same Claude models run inside chat, Claude Cowork, Claude Code, Claude Design and every other place Claude appears. Lau describes these as separate workspaces used for different types of work.